**Q: My MCP server has a multi-step workflow and needs to remember things between tool calls. If sessions go away, where does that memory go?**

It stays on your server, and the model refers to it by name. Under SEP-2567, the Model Context Protocol proposal created 2026-03-11, a server that needs to maintain state across tool calls returns an identifier from a creation tool and accepts that identifier as a parameter on subsequent calls. The proposal calls this identifier an explicit state handle, and it takes the place of implicit session-scoped state.

For a shopping workflow, `add_item` no longer operates on an unnamed per-session cart. The server exposes `create_basket`, which returns a `basket_id`, and `add_item` takes that `basket_id` as an argument.